**Worked example: a BAMAgent tax-loss harvesting analysis**

BAMAgent is the internal agent platform of Balyasny Asset Management (BAM), an investment firm. It goes a step beyond the firm's chat platform by doing multi-step research and analysis that can run for hours or days, with agents in parallel. Chief AI Officer Charlie Flanagan described one of its runs in an interview Anthropic published on September 17, 2026.

**The general pattern.** An agent plans the work, uses approved internal systems, runs the analysis, checks its intermediate outputs and hands back a research artifact, model or decision-support package for a person to review. Jobs of this kind include maintaining a company research package, preparing for an earnings or macro event, and converting new evidence into financial scenarios.

**The run.** Given a tax-loss harvesting analysis, the agent:
1. explored 90,000 database tables;
2. found the relevant mutual fund holdings data;
3. built its own weighting system.

**The review.** BAM's team examined the output. Flanagan said the result was more comprehensive than what a traditional approach would have produced.

**The boundaries.** Models at BAM are confined to the tools and data sources approved for the particular user and task, and they cannot give themselves additional access. Flanagan said the arrival of Claude Fable 5 did not fundamentally change security, since reasoning or planning better does not earn a model broader authority. People remain responsible for investment judgment and accountable for it.

**The ingredients.** Flanagan attributed production-quality results to two necessary parts. Claude Fable 5 supplies reasoning, synthesis and multi-step problem-solving. BAM's harness, the system around the model, supplies workflow design, approved data and tool access, retrieval context, permissions, monitoring and human-review controls.